The callback handler of a parking-permit portal pulls the ID token out of Claude's reply and throws the rest away. The portal recently began asking residents for ongoing access, yet it has nothing saved with which to renew a token later.

In Sign in with Claude (beta), once **Offline access** is on in the app's **Permissions** tab and `offline_access` is in `scope`, the Step 3 response, which answers the exchange of the authorization code, adds a `refresh_token`. The handler has to keep that field.

Storage happens in Step 5, when the portal creates or links the account. The token is saved with the user's `sub`. If that resident already has a refresh token on record, the new one takes its place. The stored token lets the portal obtain a new ID token without sending the resident back to Claude.